The excerpts in a Claude Managed Agents risk detection finding cover only part of what happened in a flagged agent's session. An administrator who wants to read the session from beginning to end can get there from the finding itself. The route has two moves: open any one of the transcript excerpts, then click the control named **Open session**.